**`--format yaml` with lists and streams in the `ant` CLI**

`--format yaml` prints Claude API responses from the `ant` CLI as YAML. For a list, the items form one YAML list, and for a stream, the events do the same, so a YAML parser can read the output. Adding `--raw-output` changes one case: strings selected by `--transform`, the flag that filters a response with a GJSON path, print as plain lines instead.

```bash
ant models list --format yaml
```